`user_profile_not_billable` is a refusal code for Claude API requests that bill a customer through Linked billing (beta). It can mean that the customer's Claude organization can't be billed. One example is an organization that has no billing set up. On `/v1/messages`, the code is found in `error.details.error_code`, and the refused request is not charged to you instead.